**Q: Beyond tagging images, what did Wedia say it wanted to do next with Claude?**

A: In Anthropic's case study, Wedia Group described Claude as a key enabler of its product roadmap and named three planned expansions for its digital asset management platform. The company planned to use Claude for generating social media content, for providing AI-assisted creative collaboration tools, and for developing more intuitive, conversational search interfaces. These were stated as plans rather than shipped features. The focus was on creative professionals, and the stated aim was to free them up for higher-value tasks.